**Decision guide: is Claude prompt caching worth adding, and where first?**

Prompt caching stores the work Claude does on request content so that follow-up requests can reuse it, lowering both their cost and their run time. These questions show whether an application will benefit.

**Does the application send the same content repeatedly?** If each request is entirely new, caching has nothing to reuse. Claude Academy's course on Claude with Google Cloud's Vertex AI puts the cache's life at 5 minutes, so repetition is what makes it useful. Real applications repeat content very frequently.

**Which parts stay the same?** Look at the system prompt and the tool definitions before anything else. A cache breakpoint, the `cache_control` marker that ends the cached portion, can be attached to either of them as well as to text blocks in messages. Because they rarely differ between requests, they are the most common caching opportunities.

**Is the stable content long enough?** Each model has its own minimum. For Claude Haiku 4.5 the figure is 4,096 tokens, totalled over all the messages and blocks being cached.

**If the system prompt is the best candidate, how is it marked?** In Python, express `system` as a list with a text block that includes `cache_control`:

```python
system = [
  {
    "type": "text",
    "text": "You are a senior software...",
    "cache_control": {"type": "ephemeral"}
  }
]
```

The text above is abbreviated and stands for the application's full system prompt.

| Situation | Choice |
|---|---|
| Long, fixed system prompt sent often | Breakpoint on the system text block |
| Fixed tool list sent often | Breakpoint on a tool definition, such as the last one |
| Content sent only once | No benefit from caching |